**Can Claude Code stop an MCP tool call only when one of its arguments has a certain value?**

Yes. Add a deny rule to a Claude Code settings file in this form:

```
mcp__<server>__<tool>(param:value)
```

Here `<server>` is the name you gave the MCP server, `<tool>` is the tool's name, and `param:value` is the input parameter and the value you want blocked. The rule goes in the `deny` list under `permissions`. Check your version first, because parameter rules for MCP tools in settings files require Claude Code v2.1.352 or later. The rule has to name one specific tool plus a parameter. Claude Code skips a parameter rule aimed at a whole server or at a tool pattern when it loads the file.